**Crop origin: mapping Claude's answer back to the full image**

The crop origin is the point in the full image where a cropped region's top-left corner lies. Claude sees only the crop, so its coordinates start from that corner and need the origin added back. In Python, for a crop small enough that Claude doesn't resize it:

```python
crop_x, crop_y = 1500, 900       # crop origin in the full image
x1, y1, x2, y2 = 35, 60, 59, 84  # box Claude returned for the crop
full_box = [x1 + crop_x, y1 + crop_y, x2 + crop_x, y2 + crop_y]
# [1535, 960, 1559, 984]
```

Cropping preserves precision that small elements lose to downscaling. A high-resolution-tier model is the other remedy.